A maintenance script can print the name of the organization that it is about to change before it does anything else. The Claude Admin API returns that information in this shape:

```json
{
  "id": "12345678-1234-5678-1234-567812345678",
  "type": "organization",
  "name": "Organization Name"
}
```

The organization described is the one that your credential belongs to. The endpoint is `/v1/organizations/me`, and the Python SDK reaches it through `client.organization.retrieve()`:

```python
client = anthropic.Anthropic()

organization = client.organization.retrieve()
print(f"name: {organization.name}")
```